**Decision guide: whether to add Stewdio to Claude**

Three questions help in deciding whether to add Stewdio, a plugin in the Claude marketplace.

**Does the work match?** Stewdio fits people who need motion graphics, animations or brand assets and who want to start by describing the piece to Claude, then finish it in a visual editor. The editor is Stewdio's own, and it is where the result of the description gets refined.

**Is the tool set acceptable?** Stewdio's marketplace entry lists 18 tools, given here in alphabetical order:

```
capture
create_assets
create_comment
create_file
delete_asset
delete_file
edit_xml
list_assets
list_comment_threads
list_files
open_stewdio
read_documentation
read_xml
rename_asset
rename_file
resolve_comment_thread
send_feedback
write_xml
```

The names include verbs such as create, edit, write, rename and delete as well as list and read. Two of the 18, `delete_asset` and `delete_file`, are deletion tools by name.

**Is the developer trusted?** The entry for Stewdio carries this warning: "Only use plugins from developers you trust. Anthropic does not control which tools developers make available and cannot verify that they will work as intended or that they won’t change." The warning bears on the tool list above. The developer decides which tools are offered, and Anthropic can confirm neither that they behave as intended nor that they will stay as they are. A person who does not trust the developer is advised by that warning not to use the plugin.